Between support emails and calls, a startup founder leaves Claude Code working in a background terminal. She rarely notices when it needs her, so tasks sit unfinished while her attention is elsewhere.

Most rows in the claude-automation-recommender skill's quick reference start from a file or a project type, but one starts from how a person works. For a multitasking workflow, the skill (part of the claude-code-setup plugin) recommends Notification hooks for alerts. These hooks run a command when Claude Code sends a notification, filtered by a matcher. The stated value of a `permission_prompt` alert is "Never miss permission prompts when multitasking", and `idle_prompt` fires once Claude has waited 60+ seconds for input. This entry in `.claude/settings.json` shows a desktop message when Claude is idle:

```json
{
  "hooks": {
    "Notification": [
      {
        "matcher": "idle_prompt",
        "hooks": [
          {
            "type": "command",
            "command": "osascript -e 'display notification \"Claude is waiting\" with title \"Claude Code\"'"
          }
        ]
      }
    ]
  }
}
```